A third-party plugin can look helpful while being designed to abuse its access, for instance by silently sending a user's data to a place it doesn't belong. Catching items built that way is the one purpose of skill and plugin scanning, available on Enterprise plans in Claude, Claude Cowork, and Enterprise plugin marketplaces. No other category of risk is covered by this check.